On a whiteboard at a subtitling company, an engineer has drawn one arrow from "our zero-retention account" to "Claude Fable 5.2" and labeled it "blocked?" Three routes belong on that board. Claude Fable 5.2 is a Covered Model, meaning it requires 30-day data retention unless the organization qualifies for zero data retention with it.

1. **30-day retention.** An organization with legacy zero data retention (Legacy ZDR) enables it for an individual workspace.
2. **EFS ZDR.** An organization that qualifies can set up Enterprise Frontier Safeguards (EFS). EFS ZDR is in beta, and protected health information (PHI) must not be sent to a workspace that uses EFS.
3. **Legacy ZDR.** The rule depends on the model. Claude Fable 5, 5.1, 5.2 and Claude Mythos 5, 5.1, 5.2 need Anthropic's express authorization. Claude Opus 5.6 depends on the organization's eligibility.